**I ran a model over all 800 cases in my Claude eval to review them, and now I have 800 paragraphs of prose. How should I have collected this?**

Ask the per-case auditor (one isolated model call per eval case) for a structured JSON verdict instead of free text:

```
{"case_id": "...", "flags": {"ambiguous": {"flagged": bool, "reason": "..."}, ...}, "overall": "ok" | "review" | "broken"}
```

Each issue type, such as `ambiguous`, appears under `flags` with a boolean `flagged` and a `reason`. The `overall` field takes one of three values: `ok`, `review` or `broken`. To aggregate, cluster the verdicts by flag type, then surface the top issues along with example case IDs taken from `case_id`. Those clusters and examples are what you put in the audit report.